While building a language-practice bot, a developer adds an empty system message to lower Claude's effort for small talk. The Claude API rejects the request with a 400 error:

```
messages.2.output_config: Extra inputs are not permitted
```

The bot is using per-message effort, a beta feature that changes the effort level mid-conversation, but the request lacks its beta header. The general form of this error is `messages.N.output_config: Extra inputs are not permitted`, and `N` is the index of the `system` message within `messages`. Here the 2 points to the effort message.

Sending the `mid-conversation-output-config-2026-07-01` beta header resolves this cause. In the Python SDK, that means calling `client.beta.messages.create` with this argument:

```python
betas=["mid-conversation-output-config-2026-07-01"]
```

The model must also be one that supports the feature, such as Claude Opus 5.6.